HIPAA readiness and Legacy zero data retention (Legacy ZDR) serve different customers of Claude in Microsoft Foundry, and each has to be requested. HIPAA readiness is the arrangement for an organization that handles protected health information (PHI), and Foundry counts as an eligible service only when the requirements are met. Legacy ZDR is open to eligible customers on request, and it depends on Anthropic's approval.